**In the ElevenLabs cookbook's meeting-notes idea, Claude summarizes the transcript, and in the language tutor idea it gives feedback as you speak. Have I got that right?**

You have. The ElevenLabs <> Claude cookbook describes its Meeting Note-Taker idea as recording and transcribing meetings in real time, then using Claude to generate summaries, action items and key takeaways from the conversation.

Its Language Learning Tutor idea is conversation practice in any language with real-time feedback. The cookbook says Claude can correct pronunciation, suggest better phrasing and adapt the difficulty to the learner's skill level. Both are suggested projects for developers who are already comfortable with the cookbook's voice assistant.